**Q: I like pinning dated model IDs, as with `claude-sonnet-4-20250514`. Where do I find the dated snapshot name for Claude Sonnet 5.6?**

There isn't one. The Claude Sonnet 5.6 ID is fixed, with no date suffix and no separate alias, so `claude-sonnet-5-6` is the string to use. It's identical on the Claude API, Claude Platform on AWS, Microsoft Foundry, and Claude Models on Google Cloud, both Anthropic managed and Google managed. In a Python SDK request it looks like this:

```python
model="claude-sonnet-5-6"
```

Amazon Bedrock is the platform where the string differs: its `bedrock-runtime` endpoint uses `global.anthropic.claude-sonnet-5-6`.